Cost charged per task grows as volume grows, and that volume may be something no one budgeted for. A plan tier can also cap how many tasks are allowed. Together, these two pressures form the failure mode assigned to tier 5 connectors in the table that matches numbered connector tiers to the ways they break. That table sits in `credentials-and-failure-modes.md`, part of the custom-connector skill of Anthropic's Claude for Manufacturing plugin.